Before launching a scheduled deployment on Claude Managed Agents, decide which webhook notifications you will want from it. If the first scheduled run fails to create its session while no endpoint is listening for `deployment_run.failed`, that event is gone for good, and subscribing an hour later will not bring it back. The rule applies to every event type: there is no backfill, and delivery depends on the endpoint's subscription scope at the moment of emission.